The agents, sessions and environments endpoints of the Managed Agents API share one data-handling status. Their paths are:

```
/v1/agents
/v1/sessions
/v1/environments
```

For these endpoints, Claude Managed Agents (beta) is not eligible for HIPAA, which holds for all of its sub-features. It is also not eligible for zero data retention (ZDR), with self-hosted Managed Agents under Legacy ZDR as the exception.